**`individual-recording-change` (Zoom Video SDK for Web)**

`individual-recording-change` is the Zoom Video SDK for Web event that concerns individual recording consent. Two fields come in its payload: `state` and `userId`. When `state` is 'Ask', the host is asking for recording consent, and the app should respond by showing a consent dialog. The Zoom plugin's event-handling guide handles that case as follows:

```javascript
client.on('individual-recording-change', (payload) => {
  const { state, userId } = payload;
  
  if (state === 'Ask') {
    // Host is asking for recording consent
    showRecordingConsentDialog();
  }
});
```